**We have negotiated pricing with Anthropic. Does a Claude Managed Agents session budget measure what we actually pay, so our sessions run longer before hitting the cap?**

No. The budget is compared with the session's list cost, which uses public rates whatever your contract says. Three things add to it: model tokens, priced at the list price of each model that served them; web searches, at $10 per 1,000; and session running time, at $0.08 per hour. A session with 100 web searches and two hours of running time accrues $1.16 before tokens are counted. With a discount, the session still reaches its cap when the list-price total does, and the amount you are billed may be lower.